**Our old pipeline (Claude Opus 4.1, plus some Opus 4.5) writes the first words of the assistant's reply itself. Will Claude Opus 5.6 accept that?**

That technique is called prefill: ending `messages` with a partly written assistant turn. Claude Opus 5.6 rejects it, and such a request can return a 400 error.

Coming from Claude Opus 4.1 or Claude Opus 4.5, prefill is one of three things to strip out. Claude Opus 5.6 also rejects thinking budgets and sampling parameters (`temperature`, `top_p`, `top_k`). Thinking is always on.

As for cost, Claude Opus 5.6 charges less per token than both older models, but identical text can consume more tokens. This list isn't exhaustive; each starting model has a full migration checklist.